**Q: What does `credential_host_unreachable_error` mean?**

It is a `session.error` type in Claude Managed Agents, and it signals a mismatch between two host lists: a vault credential allows a host that the environment's networking does not. The credential has an `allowed_hosts` list and so does the environment, and both lists must name the vendor host. The road trip planner quickstart in anthropics/claude-quickstarts shows the setup involved. Its environment limits networking to `developer.nps.gov` and `api.windy.com`, and its vault holds one credential for the National Park Service API and one for Windy. If you see this error, compare the two `allowed_hosts` lists and add the vendor host where it is missing.